**After I interrupt a Managed Agents session, my UI keeps a half-written message in its "typing" state forever. I thought the final message always came?**

It does on a normal turn, but not necessarily otherwise. If a Claude Managed Agents turn errors or is interrupted, the buffered `agent.message` that would conclude a live preview (the partial text built from `event_delta` events) may never be emitted. A client that waits only for that event leaves the preview open.

The event to watch is `span.model_request_end`, which marks the end of model inference and still arrives in those cases. When you see it, close any preview that has not been reconciled, meaning any that no buffered `agent.message` has replaced. Don't treat the leftover partial text as a final message.